**Image resolution as an input-trimming lever**

Image resolution is one of the things to adjust when trimming input on the Claude API. The rule is to send each image at the resolution the task needs. This belongs to the same group as removing unused prompt text: it gives the model less to read. Every uncached input token adds to time to first token (TTFT), the wait before a response begins, so trimming image input helps where that first-token wait is the one that matters.